**Four causes behind `user_profile_not_billable`**

The code `user_profile_not_billable` comes with HTTP `403` when the Claude API won't charge a request to a customer under linked billing, part of Claude Platform OAuth (beta). Work through its causes in this sequence:

1. The credential that the request authenticates with.
2. Operator-only authentication being turned off.
3. The customer's organization, which may be ineligible or have no billing set up.
4. Something that only Anthropic can see.

Having the same organization link again can resolve only the second cause, so identify which one applies before you send the customer back to approve.